To pull older records from the Activity Feed of the Claude Compliance API and remember where you stopped, keep a cursor, which is the opaque `last_id` string from a response. With no cursor yet, request the first page; with one, pass it back:

```text
GET /v1/compliance/activities?limit=100
GET /v1/compliance/activities?after_id={cursor}&limit=100
```

After every response, save `page.data`, then replace the cursor with `page.last_id` unless it is null. Exit when `page.has_more` is false, and only then write the cursor to storage. This pattern is called a backfill loop.